**Status board entries for "working" and "retrying"**

A dashboard for a Claude Managed Agents (beta) multiagent session might list every agent's thread with a label. The session stream supplies what it needs, with `session_thread_id` and `agent_name` telling the dashboard which row to update. A thread that is rescheduling because of a retryable error should be shown as retrying, and the event behind that label is `session.thread_status_rescheduled`. The working label goes on when a thread begins activity, which the stream announces as `session.thread_status_running`.